Legacy zero data retention (Legacy ZDR) blocks Enterprise Frontier Safeguards (EFS): on Claude Platform, a workspace on Legacy ZDR can't have EFS turned on, so a platform offering EFS creates a new workspace instead. Two other cases fall outside the standard steps for turning on EFS in an existing workspace. The Default Workspace is excluded from those steps, and a workspace linked to one customer follows the rules for linked workspaces.